Students using a chemistry homework helper often work a problem on paper for ten minutes before replying. Their next message then fails with a 404, which the app shows as "service unavailable." The helper uses message threads, the Claude Messages API beta (header `message-threads-2026-08-12` on every request), and a thread expires 5 minutes after its last request. The response carries `error.details.error_code: "thread_not_found"`, the only thread error code with status 404; the other four are 400s. Expiry is one cause among several, and the error doesn't say which applied. The remedy is the same regardless: resend the whole conversation from the app's own copy, with `system` and `tools`, as a new create request.

```json
"thread": {"type": "create"}
```

Later turns continue from the new response `id`.